**Which server errors leave a customer's refresh token usable**

Just one kind of `5xx` answer to a token refresh shows that nothing was revoked in Claude Platform Linked billing (Claude Platform OAuth, in beta). Three things must hold together: the status is `503`, the JSON body has a top-level `"type": "error"`, and the headers include `retry-after`. A `503` missing either mark, like any other `5xx` from `auth.claude.com`, means the refresh might have gone through with its answer lost. Anthropic's Python sample computes the three-part test as `refused` and returns its negation for `5xx` statuses from the function `is_lost()`.

```python
# body: the response's parsed JSON object
refused = (
    response.status_code == 503
    and body.get("type") == "error"
    and "retry-after" in response.headers
)
```